A bookkeeper, Owen, needs three more columns in an expenses table in Claude Docs. His plan so far is to rebuild the table from scratch, because he works by keyboard and can't find another way.

The table's cell menu adds and deletes rows and columns. Owen presses Shift+F10 in a table cell, or Fn+Shift+F10 on a Mac laptop. On a Windows keyboard that has a Menu key, that key does the same. The menu opens with focus on its first item, and a screen reader announces "Cell actions."

The Down arrow and Up arrow move, Return (Enter on Windows) or Space chooses, and Escape or Tab goes back to the cell. Owen needs the menu only once: after he inserts a row or column from it, Cmd+Y (Ctrl+Y on Windows) inserts another one, so two more presses finish the job.